An administrator who wants an endpoint security allow rule for Claude Desktop on third-party (3P) to keep working after version updates should match on who signed the binary, not on where it is stored. The binary in question is the agent helper, which the app launches to run chats, tasks, and Code sessions. Each new build of it gets a different 12-character folder name in its path, and that folder is the one written as `<build-id>`.